Priya had just been promoted to engineering manager at a logistics company, and her director suggested she find a talk from a working technology leader on planning a team's roadmap. She could not attend anything live because of her on-call rotation, so she needed something she could watch whenever she had an hour free.

One that fits is "How to Roadmap with Decisions Rather Than Dates," a webinar hosted on claude.com and available on demand. The featured speaker is Will Larson, CTO at Imprint. The session is part of the Guest Lecture: Leadership in Engineering series. Priya noted one condition before passing it to her team: in that series, the views expressed are the speakers' own, not Anthropic's. When she quotes the talk in her planning notes, she should attribute its ideas to Larson.